The default AWS Region provider chain is what the Java SDK's beta client for Claude Platform on AWS uses to discover a region, and it comes into play through `AwsBackend.fromEnv()`. That call is the only case in which the Java SDK reads the region from the environment. Besides the environment, the chain checks your AWS config file and EC2 instance metadata. A Java application can also set the region explicitly with `.region()`.